`ir_swap` is the LSEG swap pricing tool called in the swap spread step of the `/macro-rates` command, part of the LSEG Financial Analytics Plugin. Claude is told to use it in two stages, list and then price, at the 2Y, 5Y and 10Y tenors. At each tenor the swap spread is computed as the swap rate minus the government yield, and Claude then assesses financial conditions.